**Timeline: When the Semgrep Plugin Acts in Claude Code**

The Semgrep plugin brings Semgrep's static analysis engine, its code-scanning component, straight into the Claude Code workflow. Its activity is tied to four moments, listed here in the order that a user meets them.

1. **After installation.** The user runs `/semgrep-plugin:setup_semgrep_plugin`. That command configures Semgrep and authenticates the user's account.

2. **At session start.** Semgrep injects secure coding defaults. The aim of these defaults is for Claude to follow security best practices by default.

3. **With each prompt.** The secure coding defaults are injected again. The guidance therefore arrives both when the session opens and alongside every prompt that the user sends.

4. **After every file write or edit.** A post-tool hook, meaning an automatic action triggered by the write or edit, runs a Semgrep scan on the code that changed. Injection flaws, hardcoded secrets and insecure patterns are among the issues that the scan checks for. The purpose of scanning at this point is to catch vulnerabilities before they reach the codebase.

Only the first moment asks the user to run a plugin command. The third and fourth repeat throughout a session, once per prompt and once per file change. In the words of the plugin's marketplace listing, the arrangement provides a "continuous security feedback loop," and the listing says it needs no manual intervention.